**Can Claude work with my own files and a website at the same time, or do I have to do those as two separate jobs?**

One conversation covers both. Claude Cowork reads files from folders on your computer, pulls live data from the web, and merges the two into a single deliverable.

A typical finance case: you point Claude at a folder of quarterly board decks and at FRED, an economic data site. Claude takes your revenue figures from the decks, gets GDP growth and inflation for the same quarters from FRED, and builds one chart comparing your revenue growth to those indicators. When you start the task from the Claude Desktop app, local files are read through that app while it's open, and websites are reached through Claude in Chrome.